**Mods gone after crashes. Do they come back?**

*Claude Code dropped my installed mods mid-session after a few crashes. Wait it out, or do something?*

Waiting won't help, because they don't return on their own in that session. When the worker thread that runs installed mods (plugins that execute code inside Claude Code) crashes three times, Claude Code can unload all mods other than the built-in ones. Once unloaded, they remain off until you take one of two actions: run `/reload-plugins`, or start a new session. The unload also covers any mods your organization installed through managed settings, such as a policy or audit mod, so those are off for the same stretch and depend on the same two actions.